**Q: I'm new to S&P Global's plugin in anthropics/financial-services. When I ask for a banker-style M&A tear sheet, what data does Claude go looking for, and in what order?**

The tear-sheet skill's Investment Banking / M&A reference gives Claude a plan of six queries:

1. Profile and identification
2. Segments and financials
3. Valuation and comps (comparable public companies)
4. The company's own M&A activity, meaning acquisitions and divestitures over the last 5 years
5. Comparable transactions, data permitting
6. Relationships and ownership

These six are a starting point, not a limit. When a query comes back incomplete, the skill tells Claude to break it apart into smaller queries and follow up.